**A 404 for a project file that was listed earlier**

A 404 from the Claude Enterprise Compliance API on a previously valid project file ID does not prove that the file is gone. If the project is in the new projects experience, shown by `is_coordinated` being `true`, the file may simply have been saved since it was listed, because every save replaces the ID and retires the old one. The fix is to look up the up-to-date ID with a fresh call to List project attachments.